**Comparison: the Claude Console wizard and the Admin API for federation resources**

Workload Identity Federation (WIF) lets a workload exchange its identity provider's JWT for a short-lived Claude API token. It depends on three resources: a federation issuer (the registered provider), a service account (the identity the token acts as) and a federation rule (which binds the two). You can handle them through two routes.

**Where you work.** The guided route is **Connect workload**, found on the Workload identity page of the Claude Console at `platform.claude.com/keys/workload-identity`. It creates all three resources in one pass. The programmatic route is the Admin API, with separate references for service accounts, federation issuers and federation rules.

**What lifetime you get by default.** The routes differ here. The wizard prefills `token_lifetime_seconds=600` and `oauth_scope=workspace:developer`, both of which you can edit. An API request that leaves `token_lifetime_seconds` out receives 3,600 seconds. To reproduce a wizard-made rule's 600-second lifetime through the API, set the value explicitly.

**What the wizard tests.** Before creating anything, it offers an optional **Verify issuer** dry run, which confirms that Anthropic can fetch and parse the JWKS (the provider's public keys) from the URLs you typed. After creation, it waits 15 minutes for your workload to complete a token exchange. If nothing arrives in time, the resources remain, and the federation rule's detail page lets you run the test again.

**What you carry away.** Copy the rule ID (`fdrl_...`) and service account ID (`svac_...`) from the wizard. Every exchange request includes both, plus the organization ID. A rule that covers more than one workspace also requires the workspace ID.